**Line by line: a TypeScript classifier for Delete project outcomes**

The function below makes no request. It takes the outcome of one Compliance API Delete project call on a claude.ai project in the new projects experience (Claude Enterprise) and names the next step.

```typescript
type Step =
  | { kind: "done" }
  | { kind: "stop" }
  | { kind: "backoff" }
  | { kind: "wait"; minSeconds: number }
  | { kind: "investigate" };

function nextStep(outcome: Response | "timeout"): Step {
  if (outcome === "timeout") return { kind: "backoff" };
  if (outcome.status === 200) return { kind: "done" };
  if (outcome.headers.get("x-should-retry") === "false") return { kind: "stop" };
  if (outcome.status >= 500) return { kind: "backoff" };
  if (outcome.status === 429) {
    return { kind: "wait", minSeconds: Number(outcome.headers.get("retry-after")) };
  }
  return { kind: "investigate" };
}
```

A timeout has no headers to read, so handling it at the top does not disturb the required order.

For real responses the order is fixed and the first match decides. The `x-should-retry: false` test sits above both status tests, which means a 503 or 429 bearing that header yields `stop`. A 5xx without it yields `backoff`. A 429 without it yields `wait`.

The field is named `minSeconds` because `retry-after` gives the shortest permitted pause. The caller sleeps at least that long, and it backs off when one 429 follows another.

The last line catches responses such as 403 (refused by organization settings) and 409. These are not in the retry rules. A 409 Conflict caused by a blocking session means that the call deleted nothing. The retry branches cover a different condition: a 429, or a 503 with no error code, can come back after some of the project's sessions have already been removed.